**Q: A teammate says web fetch is on by default now, so we can delete it from our Messages API request. True?**

Your teammate is describing Managed Agents, where web fetch is on by default in the agent toolset. The Messages API works differently: Claude has web fetch only when a `web_fetch` tool is listed in the request's `tools`. Keep the entry, as in this Python SDK call:

```python
response = client.messages.create(
    model="claude-opus-5-6",
    max_tokens=4096,
    messages=[{"role": "user", "content": "Summarize https://example.com/research-paper"}],
    tools=[{"type": "web_fetch_20260318", "name": "web_fetch"}],
)
```

The default in Managed Agents also comes with fewer options, since `max_uses`, `citations` and `cache_control` are not available for web fetch there.